To find the parts of a document that are relevant to a user's question, a program can split the document into chunks by section, turn every chunk into an embedding (text converted to numbers), and load those embeddings into a newly created vector store. When the question arrives, the program embeds it too and searches the store for the most relevant chunks. Claude Academy teaches this five-step sequence as the RAG (retrieval-augmented generation) implementation in its course "Building with the Claude API".